The nda-review skill in Anthropic's commercial-legal plugin (claude-for-legal repository) tells non-lawyers how to find an attorney, solicitor, barrister or other authorised legal professional: contact the professional regulator for a referral service. It names the state bar in the US, the SRA or Bar Standards Board in England & Wales, and the Law Society in Scotland, Northern Ireland, Ireland, Canada or Australia, or the equivalent body in the user's jurisdiction. The pointer appears at the gate before signing a GREEN NDA.